**Top-level fields of the Google-managed data controls object**

`GET /v1/user_profiles/{user_profile_id}/providers/google/data_controls`, a beta endpoint of the Claude API, returns a `BetaGoogleManagedDataControls` object for Claude on Google Cloud's Agent Platform. The object has six top-level fields:

- `type`, always `google_managed_data_controls`
- `bucket_label_value`, the label value that every bucket set up for the profile must have
- `cmek`, the customer-managed encryption key control
- `storage`, the customer-owned storage control
- `updated_at`, an RFC 3339 timestamp
- `user_profile_id`, the `uprof_...` ID of the user profile that the controls belong to